A procurement manager tells the setup interview of a legal tool that he is not a lawyer, though his company has an in-house attorney. He wants to know whether he now has a reduced version, and whether every result will repeat a warning.

Neither happens under the cold-start-interview skill of the `regulatory-legal` plugin (anthropics/claude-for-legal). When a non-lawyer answers, with or without attorney access, the skill tells Claude to give an explanation once and not repeat it on every output. The explanation says that every feature remains usable: research, review, drafting and tracking.

One change concerns framing. Outputs become research for attorney review rather than verdicts. Instead of "GREEN — sign it," he gets "here's what I found and here are the questions to ask before you sign." The skill calls that more useful than a green light he cannot be sure of.